# Troubleshooting: Claude Code requests fail or Claude Desktop demands an update in a HIPAA organization

**Applies to:** Claude Enterprise organizations with the HIPAA configuration, the organization setting for customers that have a Business Associate Agreement (BAA) with Anthropic.

**Symptom in the terminal.** Every Claude Code request fails with an `API Error`. The message names two versions: the minimum version and the version the developer is on.

**Symptom in Claude Desktop.** An **Update required** dialog tells the developer to update Claude Desktop to continue using the **Code** tab.

**Cause.** The app is older than the minimum version. For organizations with the HIPAA configuration, Anthropic's servers reject requests from such versions, so the remedy is an update.

**Confirm it.** The minimums are Claude Code v2.1.285 and Claude Desktop v2.19675.0. To see which Claude Code version is installed, run:

```bash
claude --version
```

The command doesn't change between Bash, Zsh, and PowerShell. A supported installation prints `2.1.285 (Claude Code)` or a higher number. If the `API Error` names a higher minimum than that, go by the error, because Anthropic raises the minimum as time passes.

**Fix.** Update the app that shows the symptom. Where the organization uses both the terminal and Claude Desktop, update both apps, since each has its own required version.

**Prevent a repeat.** A version that works today can fall below a later minimum. Administrators need an ongoing process that keeps Claude Code and Claude Desktop updated, rather than a single update on the day the configuration is applied.